**Q: Import paths for an MCP server on v1 of the TypeScript SDK?**

The Node/TypeScript guide in Anthropic's mcp-builder skill (anthropics/skills repository) gives five key imports for v1 of `@modelcontextprotocol/sdk`:

```typescript
import { McpServer } from "@modelcontextprotocol/sdk/server/mcp.js";
import { StreamableHTTPServerTransport } from "@modelcontextprotocol/sdk/server/streamableHttp.js";
import { StdioServerTransport } from "@modelcontextprotocol/sdk/server/stdio.js";
import express from "express";
import { z } from "zod";
```

Three come from the SDK itself: the `McpServer` class that initializes the server, plus two transport classes, `StreamableHTTPServerTransport` and `StdioServerTransport`. The other two come from separate packages: `express` is a default import from `express`, and `z` comes from `zod`, which the guide uses for input validation schemas. All three SDK paths end in `.js`. The guide is intended only for projects already on v1, and it points new servers to its v2 counterpart.